Subscribers to a gadget-buying newsletter can ask its assistant about new phones and laptops. The assistant runs on Claude Opus 5.5, and the editor wants a footer telling readers how recent its built-in knowledge is. The developer has seen two different cutoff terms and doesn't know which to print.

For Claude Opus 5.5 the choice makes no difference, since both are June 2026. The training data cutoff is June 2026, and so is the reliable knowledge cutoff, defined as the date through which a model's knowledge is most extensive and reliable.

The date to avoid is the release date. Claude Opus 5.5 came out on September 22, 2026, months after its cutoff, so a footer using that date would overstate what the model knows. The footer should say June 2026.